**Serving the model catalog from an internal mirror**

To have Claude Desktop on 3P (third-party) read Anthropic's model catalog from inside your network, copy two files without altering them: the catalog at `https://downloads.claude.ai/model-catalog/v1/catalog.json` and the signature file that goes with it. Place the signature at the catalog's mirror address with `.raw-sig.json` appended, so a catalog at `https://mirror.example.com/catalog.json` has its signature at `https://mirror.example.com/catalog.json.raw-sig.json`. Then give the catalog's address in `modelCatalogUrl`, a string key supported since version 2.110.0. The Admin Console does not offer this key.